Results from the beta Usage and Cost Analytics API on Claude Platform arrive biggest first, not in date order, unless the request says otherwise. A daily report grouped by model can therefore open with a day from the middle of the week, because the ranking spans the full range. The metric used for that ranking is `order_by`, which defaults to `total_tokens` on the usage endpoint and `amount` on the cost endpoint. Sending `order=asc` turns the order around.